# Troubleshooting the email-agent demo's example actions

These entries cover two TypeScript action templates in the email-agent demo (anthropics/claude-agent-sdk-demos repository): the CEO weekly summary and the urgent-support labeler. An action's handler runs on a click in chat and returns an `ActionResult` with `success` and `message`.

**The labeler checked mail older than `hoursBack`.** Its query works in whole days and rounds up:

```typescript
const query = `to:support@company.com newer_than:${Math.ceil(hoursBack / 24)}d`;
```

Values such as 2 or 12 still cover one full day.

**The CEO summary failed, but no error was logged.** Read the message. "No CEO weekly updates found in the last N weeks" is an early return with `success: false` for an empty search, and the AI was not called.

**The labeler succeeded but labeled nothing.** This is its normal no-match outcome: `success: true` with "No urgent support emails found".

**The notification was not a high-priority warning.** The labeler calls `context.notify(message, { type, priority })` with `"warning"` and `"high"` only when urgent emails exist. Otherwise it sends `"info"` and `"normal"`.

**Something threw, but no exception reached the caller.** The example handlers catch errors instead of rethrowing them. They write an error-level log entry and put `error.message` into the result:

```typescript
} catch (error) {
  context.log(`Failed to summarize CEO updates: ${error}`, "error");
  return {
    success: false,
    message: `Failed to generate summary: ${error.message}`
  };
}
```

Progress lines written with `context.log(message)`, such as "Found 3 CEO weekly updates", show how far the handler got before the failure.